No hook for editing the outer `tool_result` block exists in the Go SDK's tool runner for Claude (beta), so `cache_control` cannot be placed there. Prompt caching of tool output still works one level down, inside the content that the handler hands back. The handler builds a text block, gives it an ephemeral cache marker and wraps it in the content union. The marker comes from `anthropic.NewBetaCacheControlEphemeralParam()`, and the block goes in the `OfText` field of `anthropic.BetaToolResultBlockParamContentUnion`. Below, `longText` is the string the tool produced.

```go
return anthropic.BetaToolResultBlockParamContentUnion{
	OfText: &anthropic.BetaTextBlockParam{
		Text:         longText,
		CacheControl: anthropic.NewBetaCacheControlEphemeralParam(),
	},
}, nil
```